A data engineer, Wen, built a Claude Code mod that reports on a pipeline job with a line in the terminal transcript. When the job finishes, she runs the same command again and expects a fresh line at the bottom. No new line arrives.

That is how `$.ui.place` (Claude Code v2.1.314 or later) treats a repeated `id`. As long as the first row, the line her mod added, is still in the transcript, a second call with that `id` adds nothing and resolves with the `requestId` of the row already there.

```javascript
const first = await $.ui.place({ id: 'job-status' })
const second = await $.ui.place({ id: 'job-status' })
// second carries the first row's requestId
```

To update the text, her mod redraws the existing row rather than placing it again. A separate row would need its own `id`.